`GetMeetingChatController()` is the `IMeetingService` method that the Windows Meeting SDK chat example in the partner-built Zoom plugin uses to begin chat setup. The plugin lives in Anthropic's knowledge-work-plugins GitHub repository, and the example is written in C++. The method returns a pointer to an `IMeetingChatController`, the object that provides the meeting chat API. If that pointer is null, the example's `initializeChat` function writes an error to `std::cerr` and returns without doing anything further.

```cpp
g_chatController = meetingService->GetMeetingChatController();
if (!g_chatController) {
    std::cerr << "Failed to get chat controller" << std::endl;
    return;
}
```